**Back from lunch to a quiet session**

Before stepping out, a developer on an e-book conversion service asked an agent to repair a set of chapter files. She returns to the session page in the console of her self-hosted Claude Managed Agents server, sees the badge **Idle**, and nearly starts a fresh session, assuming this one gave up.

The badge alone doesn't show that the work ended. While a tool call waits for the user, the session's badge says **Idle**. The sign to look for is on the tool call's card, which shows **Approve** and **Deny** when the call needs her decision.

She finds the card, reads what the agent wants to run, and clicks one of the two buttons. The session page updates as the agent works, so she can follow the progress from there.